`NativeEventHandler` is the unmanaged C++ class in the callback bridging pattern of the Zoom plugin's guide "SDK Wrappers and GUI Integration" (Anthropic's knowledge-work-plugins repository). It is a singleton obtained with a static `GetInst()`. Its methods, `onSessionJoin()` for example, forward what happened to `ZoomSDKManager`, the managed C++/CLI wrapper, by calling `OnSessionStatusChanged` on its `Instance`.

```cpp
class NativeEventHandler {
public:
    static NativeEventHandler& GetInst() {
        static NativeEventHandler inst;
        return inst;
    }

    void onSessionJoin() {
        ZoomSDKManager::Instance->OnSessionStatusChanged("Joined", "Session joined successfully");
    }
};
```